Gabriel, an integration developer, wants to follow a long debugging session from a second computer down the hall. He tries Claude Code's Remote Control, which connects claude.ai/code to a session running on his machine, and gets "Remote Control is disabled by your organization's policy". He notices that the message doesn't tell him to contact his organization admin.

That omission points to the HIPAA configuration. When an organization has it applied, Remote Control is off by default. Gabriel can confirm by running this in Claude Code and looking for `HIPAA` on the `Organization configuration` line:

```text
/status
```

An Owner can turn Remote Control on once the unified HIPAA configuration is applied, so Gabriel's next move is to ask one. After the Owner has enabled it, he restarts Claude Code.